**My effort-only message was fine until I added a neighbor**

*So here's my puzzle. An empty system message setting effort worked at the start of `messages`. Then I put a text system message right behind it, figuring the text one isn't technically first. Is that allowed?*

It isn't. The Claude Messages API, on models that support mid-conversation system messages, judges consecutive `role: "system"` messages together. Once any member carries content (`text`, `tool_addition`, or `tool_removal` blocks), the placement rules cover the whole group. Your pair therefore can't open the array. The group must directly follow a `user` turn or an `assistant` turn ending in a server tool result, precede an `assistant` turn or end the array, and stay out of the gap between `tool_use` and `tool_result`. Move start-of-conversation text to the top-level `system` field.